The Oak National Academy connector for Claude does not expose the whole of Oak's library. Its marketplace listing says that a small amount of Oak's content is not available through the connector, and gives copyright and licensing restrictions as the reason. For the full library of Oak's teaching resources, the listing directs users to thenational.academy.